**Why Claude for Desktop may show no MCP controls**

If Claude for Desktop displays no interface elements for the Model Context Protocol (MCP), one thing to check is whether any server has been set up correctly, because those elements appear only after at least one server is properly configured. Servers are declared in the app's configuration file, `claude_desktop_config.json`. Inside that file, the place to add them is the `mcpServers` key.